Paying first and using the service second is how a new Claude Console organization gets started with the Claude API. You enter payment details and fund the account before making use of the API. This model is called prepaid billing, and what you buy under it are usage credits, which sit in the organization's balance once purchased.